Ten seconds and one minute are the two approximate timings to recognize in a worker's log. At roughly ten seconds into a sandbox's life, a single settings reload by NVIDIA OpenShell drops open connections, which produces one `stream disconnected; reconnecting` warning; no tool call is lost when the worker reconnects. Roughly one minute past the end of the agent's work, `session idle after end_turn; stopping` marks the worker's shutdown. Both messages belong to a normal run of the Claude Managed Agents OpenShell demo in anthropics/claude-quickstarts.